**Why do I get a 400 error when I use citations with a JSON schema in the Claude API?**

*My request has `output_config.format` set and a document with citations enabled. It returns 400. Would the older `output_format` parameter get around it?*

It wouldn't. Citations and structured outputs are incompatible in the Claude API, whichever parameter you use. The 400 appears when citations are enabled on any user-provided `document` block or `search_result` block and the request also carries `output_config.format` or the deprecated `output_format`.

The conflict is structural. A cited response interleaves citation blocks with text output, and that can't satisfy the strict JSON schema constraints of structured outputs. If you need fields with citations, drop the format parameter, ask Claude for one line per field, and parse those lines in your code.